**Q: My understanding is that the plugin customizer's CRM search names just two products, Salesforce and HubSpot. Have I got that right?**

Yes. In Anthropic's knowledge-work-plugins repository, the cowork-plugin-customizer skill's `search-strategies.md` reference gives one query for identifying an organization's CRM: "Salesforce" OR "HubSpot".

The query comes with two clues to look for, which are deal mentions and customer record links. CRM is the last of six categories under the file's "Finding Tool Names" heading, after source control, project management, chat, analytics and design. All of these patterns are meant for gathering organizational context during plugin customization.